Three people share a lunch table at a research hospital: a cell biologist who spends her days at the bench, a bioinformatician who writes pipelines, and a physician who runs clinical studies. The cell biologist admits that she has never used an AI tool and assumes any training would be pitched at the bioinformatician.

The Claude Academy course AI Fluency for Scientists (beta) is meant for all three of them. Its audience is working scientists in the life sciences, whether their work is bench, computational or clinical. It requires no AI experience, so the cell biologist can start from the first lesson without preparing, alongside her two colleagues.